# Worked example: a text-only inquiry on path A

A customer emails specifications with no drawing attached. In Anthropic's claude-for-manufacturing plugin, the geometry estimate contract, which defines the part description that `quote-build` derives hours from, treats this as path A. The contract's sample shows these fields:

```yaml
geometry_path: A
drawing_revision_priced_to: null
model: { origin: built_from_text }
features:
  - { type: through-bore, count: 1, dimension: "Ø0.500 in", tolerance: null, tolerance_driver: false, surface_finish: null, reading_basis: from_text, source_ref: "rfq email, para 3" }
unreadables:
  - { what: "bore tolerance", where: "rfq email, para 3", why: "no tolerance stated and no drawing; a firm price depends on it" }
```

The revision is null because no drawing exists, and the bore is marked `reading_basis: from_text`. The email states no tolerance, so that gap is entered in `unreadables`.

The bore cites its paragraph in `source_ref`. Had that field been missing, `quote-build` would block the feature as an unsourced inference. A null `model_checks` is treated more lightly: the run degrades and says the model was never checked against a hand calculation.

Because `geometry_path` is `A`, the result is a ROM and never a firm quote. An `origin` of `built_from_text` triggers the same rule. Neither a yes from the estimator at Gate 3, the approval step, nor an override turns it firm. The plant's internal sheet labels it ROM, while the customer document calls it a budgetary estimate and says nothing about how it was estimated.

If the estimate also held `cost_down_proposals`, which are ideas for making the part more cheaply, they would appear on the internal sheet alone. No wording of them may enter the customer quote.